**To cut down on mounted secrets, may I point `ANTHROPIC_IDENTITY_TOKEN_FILE` and `CLIENT_ASSERTION_FILE` at the same path?**

Use two paths. In Linked billing, a beta feature on the Claude API, those variables name two different JWTs:

- `ANTHROPIC_IDENTITY_TOKEN_FILE` names the federation JWT, which SDK and CLI code uses to act as your operator service account.
- `CLIENT_ASSERTION_FILE` names the client assertion, which goes with requests to `auth.claude.com` and must be issued for your app's **Expected audience**.

The two tokens usually need different audiences, so one JWT generally can't serve both purposes. Store each in its own file and set each variable to the matching path.